**We moved our changelog from a plain text document to one block per entry, and `start_char_index` vanished from Claude's citations. Bug?**

That change is expected. Claude API citations of custom content documents, where you supply the text blocks yourself, point to block positions instead of characters or pages. The citation type becomes `content_block_location`:

```json
{
  "type": "content_block_location",
  "cited_text": "The exact text being cited",
  "document_index": 0,
  "document_title": "Document Title",
  "start_block_index": 0,
  "end_block_index": 1
}
```

`start_block_index` is 0-indexed and `end_block_index` is exclusive, so this example covers only your first changelog entry. The `cited_text` field gives the passage being cited, and it does not count toward output tokens. Update your highlighter to read the two block fields for this type.